The database administrator of a property management company gets a request to let staff ask Claude questions about rent and occupancy records. He has two questions before agreeing: what will the tool be able to read, and could it alter a record?

The Motley AI listing in the Claude marketplace answers both. According to the listing, Motley reads only the data sources that an organization connects, and it does not change the data in the organization's databases.

The scope of reading therefore follows from what the company connects to Motley. Users can still edit things inside Motley, namely the semantic definitions such as shared metrics, and that editing requires the editor role. By the listing's account, the rent and occupancy data in the database itself is left unchanged.